**The two requests made by `GetForecast` (C# MCP weather server)**

`GetForecast`, a tool in the C# weather server of the Model Context Protocol (MCP) tutorial, calls the National Weather Service API twice. The first call fetches `/points/{latitude},{longitude}` (stored in `pointUrl`) and reads `properties.forecast`, a URL; an exception is thrown if none is provided. The second call fetches that URL and reads `properties.periods`. `ReadJsonDocumentAsync` is the server's own `HttpClient` extension that performs a GET and parses the JSON.

```csharp
using var jsonDocument = await client.ReadJsonDocumentAsync(pointUrl);
var forecastUrl = jsonDocument.RootElement.GetProperty("properties").GetProperty("forecast").GetString()
    ?? throw new Exception($"No forecast URL provided by {client.BaseAddress}points/{latitude},{longitude}");

using var forecastDocument = await client.ReadJsonDocumentAsync(forecastUrl);
var periods = forecastDocument.RootElement.GetProperty("properties").GetProperty("periods").EnumerateArray();
```